Verifying a search result is possible because each one carries a link to the original paper, says the Claude marketplace listing of a plugin that finds scholarly papers. The same listing states that the user does not have to sign in, that the user's files and accounts are not accessed, and that searches run against the plugin's public index of papers. It sums up this behavior as "Read-only," and the plugin it describes is SciSpace.